The boto3 IAM client in Python offers two calls that cover the account-level AWS setup for Claude Workload Identity Federation (WIF). `enable_outbound_web_identity_federation()` turns on outbound web identity federation, which is off by default:

```bash
python3 -c "import boto3; boto3.client('iam').enable_outbound_web_identity_federation()"
```

`get_outbound_web_identity_federation_info()` retrieves the account's STS issuer URL, the value later registered with Anthropic as the federation issuer:

```bash
python3 -c "import boto3; print(boto3.client('iam').get_outbound_web_identity_federation_info())"
```